An agent definition that works in a developer's Claude API prototype is about to be reused for a marina's berth-allocation system on Amazon Bedrock. It has listed helpers, background jobs and a second model for advice. Which parts carry over?

Multiagent orchestration in Claude Managed Agents is in beta on Amazon Bedrock for all models, with two restrictions. The agent's `multiagent` block takes only the `coordinator` type there, so `multiagent_20261001` is unavailable. Advisor models, which an agent consults for guidance, are unavailable too.

Delegation to listed subagents is the part that survives, since `coordinator` supports it. The background jobs are workflow runs, which a `coordinator` agent can't start, and it can't define subagents itself either. The developer can redesign around a fixed list of helpers with no advisor. Alternatively, the system can run where these limits aren't imposed: the Claude API, Claude Platform on AWS, or Claude Models on Google Cloud (Anthropic managed).